A company sells hosted coding sandboxes, and each sandbox calls Claude with a token that bills only that customer. The tokens expire, and the team wants new ones without sending customers back through approval.

Linked billing, part of the Claude Platform OAuth beta, issues a refresh token when **Offline access** is on for the app and the customer approved `billing:attribution offline_access`. The back end trades it for new tokens by POSTing a JSON body with five fields to `https://auth.claude.com/v1/oauth/token`. The `client_assertion` field is a JWT from the app's identity provider that authenticates the app to `auth.claude.com`. In Python:

```python
import httpx2

# refresh_token: from your secret store; assertion: your app's JWT
request = {
    "grant_type": "refresh_token",
    "refresh_token": refresh_token,
    "client_id": "clid_01ABcDeFgHiJkLmNoPqRsTuV",
    "client_assertion_type": "urn:ietf:params:oauth:client-assertion-type:jwt-bearer",
    "client_assertion": assertion,
}
response = httpx2.post(
    "https://auth.claude.com/v1/oauth/token",
    json=request,
    timeout=httpx2.Timeout(10, connect=2),
)
```

Replace the sample `clid_...` value with your app's client ID.